**Structured outputs: two checks for finality**

Structured outputs are supported with async tools on the Claude Messages API, with one caution. After a call is answered with `status: "running"`, Claude can end its turn before the outcome arrives, so a JSON response isn't always the final answer. Two checks are available. Give the schema a field that says whether the work has finished, or look at the running calls that your application tracks before you treat the response as final.